**`commercial-legal` and `corporate-legal`**

`commercial-legal`, a Claude for Legal plugin, adds playbook-aware review of vendor agreements, NDAs and SaaS subscriptions. It also provides amendment tracing, a renewal register with cancel-by alerts, escalation routing and stakeholder summaries. `corporate-legal` covers M&A diligence with tabular review and citation-per-cell, along with disclosure schedules, closing checklists, written consents, board minutes, an entity compliance tracker and post-close integration. Output from either plugin is a draft for attorney review.